**Q: What has to be true for a media file from Claude to come with C2PA Content Credentials?**

Three conditions were given when the feature was announced on September 1, 2026:

1. The file is a supported image, video, or audio file.
2. Claude produced it through the code execution tool.
3. You retrieve it through the Files API on the Claude API.

When all three hold, the file carries C2PA Content Credentials. For example, a supported audio file that Claude creates with code execution has the credentials once you fetch it with the Files API on the Claude API. You don't have to alter your requests or your response handling to get this marking.